**Q: Claude Tag sends my gateway the same token repeatedly. Does that also happen with the Google Cloud identity and the authorization server we connected?**

No, exchanges work differently. In Claude Tag federated agent access, a gateway sees the same token on many requests, because Claude reuses it for a session's requests to that gateway for about five minutes, or until the gateway answers 401 to it. Google Cloud and an authorization server take part in a token exchange instead, and each of them sees a token once per exchange. The repeated `jti` (token ID) in your gateway logs comes from that gateway reuse, which is why a gateway shouldn't treat repeats as replays.